**`answer-project-key.sh`: a bash Elicitation hook for one form**

`answer-project-key.sh` is an example script for a Claude Code Elicitation hook, which runs when an MCP server requests user input. It reads the request from stdin, lists the property names in `requested_schema` with `jq`, and accepts with the value `DOCS` only when `project_key` is the form's single field. For any other request it prints nothing, so the dialog appears.

```bash
#!/bin/bash
input=$(cat)
fields=$(jq -c '.requested_schema.properties // {} | keys' <<<"$input")

if [ "$fields" = '["project_key"]' ]; then
  jq -n '{hookSpecificOutput: {hookEventName: "Elicitation", action: "accept", content: {project_key: "DOCS"}}}'
fi
```